**`invalid_grant` inside the 30-second window**

For Linked billing in the Claude Platform OAuth beta, `invalid_grant` on a resent refresh token doesn't always end the connection, the record that ties a customer's Claude organization to one of your user profiles. Each refresh replaces the token sent. If that replaced token reaches `auth.claude.com` again within 30 seconds, two cases get `invalid_grant` with the connection left in place: the first resend of a token that was under 30 seconds old when replaced, and any resend after the first one.